**The help desk wiki doesn't match the screenshots**

Tomás maintains an internal wiki of error messages, and colleagues keep sending him Claude Code screenshots whose wording differs slightly from his entry. All of them come from an unanswered Fable usage-credits consent prompt, the mid-session question that confirms spending usage credits.

Three things change the text. The messages name the session's Fable model, so a Fable 5.2 session shows `continuing on Fable 5.2` or `Fable 5.2 now uses usage credits`. With Remote Control connected, the two messages containing "the prompt to confirm went unanswered" can instead end like this:

```text
Claude stopped here · send a message to be asked again, or switch models
```

Version matters too. Before Claude Code v2.1.257, the message that now opens with `Fable limit reached` began `Fable 5 limit reached`. Tomás files all these variants under one wiki entry.